A helper class in a car-rental chatbot project has grown awkward. It checks one variable for a key, another for a token, and has a to-do note for the colleague who signs in through the command line instead. All of this exists just to construct a Java client.

The Anthropic Java SDK already handles those cases. One call resolves credentials from the environment:

```java
import com.anthropic.client.okhttp.AnthropicOkHttpClient;

var client = AnthropicOkHttpClient.fromEnv();
```

`fromEnv()` accepts `ANTHROPIC_API_KEY`, or `ANTHROPIC_AUTH_TOKEN`, or a profile created by running `ant auth login` with the Anthropic CLI. Whichever of the three a developer has set up, the Java line stays the same, so the helper class can be removed. It is the default initialization for Claude Managed Agents work in Java, it is preferred for local development, and it keeps keys out of the code.